**Labeling why each reply ended**

An operations engineer named Farid is building a dashboard for a customer support bot. He currently guesses why a reply ended by checking whether the last character is a period.

Responses from the beta Claude Messages API (POST `/v1/messages`) carry `stop_details`, structured information about why output stopped. Besides `refusal` and `pause_turn`, its `type` can be:

- `max_tokens`: the response reached `max_tokens`.
- `server_timeout`: the response reached the server timeout.
- `end_turn`: the model reached a natural stopping point.
- `tool_use`: the model called one or more tools.
- `stop_sequence`: the model wrote a stop sequence.
- `compaction`: the server compacted the conversation.
- `model_context_window_exceeded`: the turn filled the model's context window.
- `schema_enforcement_failed`: the output didn't match the schema.

Farid can chart these types directly. His code should also accept `null`, which `stop_details` holds when the `stop_reason` has no additional detail to report.